**Q: Surely the tool runner in Anthropic's SDKs handles every kind of tool? I planned to mark my slow video-export tool as async and let the runner loop over it.**

That plan won't work, because the SDK tool runner is not available with async tools. For an agent that uses them, you call the Claude Messages API directly and write the async tool loop yourself.

So budget for that code. Your loop sends each request, keeps track of which calls are still running, and delivers the export's late result (the result that arrives after the conversation has moved on) at the end of `messages`. Declare the wait tool on the first request too, since adding it later changes `tools` and invalidates the prompt cache.